An expense-sorting tool labels receipts as travel, meals or supplies through the Claude Messages API. Right after its developer changes the `anthropic-version` header to `2026-10-21`, every call fails with a 400 error. He tries another Claude model and gets the same result.

The cause is in the request body, which still sends `temperature` and `top_k`. API version `2026-10-21` removed three request parameters from the Messages API: `temperature`, `top_p` and `top_k`. A request that sends any one of them returns a 400 error on every model, which explains why swapping models changed nothing. The parameters have to be left out altogether. In Python, with the request body held in a dictionary:

```python
for name in ("temperature", "top_p", "top_k"):
    request_body.pop(name, None)
```

On Amazon Bedrock this version is available only for Claude 4.7 and later models.